An auction-catalog writing service knows each auction house by a row number in its own database. When a house agrees to pay for its Claude usage, the developer needs to tell Anthropic which customer is approving, and she considers sending that row number.

Claude Platform OAuth (beta) expects `user_profile_id` in the pushed authorization request (PAR) to `https://auth.claude.com/v1/oauth/par`. The value is the ID of a user profile that represents the customer. The profile lives in the developer's own organization and must not be archived.

The same request sets `scope` to one of two strings. `billing:attribution` creates a connection that lets the app bill the customer's Claude organization for the Claude API requests that the customer directs it to make. `billing:attribution offline_access` also gives the app a refresh token.